Even with an AWS KMS key created and IAM permissions in order, attaching a customer-managed encryption key (CMEK) on Claude Platform on AWS may still be refused by Anthropic. Two organization-level conditions have to hold first. One is that your organization has the Compliance API turned on. The other is that Anthropic has approved your organization for Access Transparency.